Every night a script copies a regional library's catalog out of its internal network so that Claude has something to search. The developer wants to drop the copy and let both a patron chat feature and a cataloging agent query the live Model Context Protocol (MCP) server.

MCP tunnels on Claude Platform connect a workspace to private MCP servers, and two APIs on the Claude API support them: the Messages API and Claude Managed Agents. Each is at research preview status, and each covers all models. Once the tunnel is active, the chat feature passes the server's tunnel URL in the `mcp_servers` array of a Messages API request. For the agent, the developer creates a session in the Claude Console, selects **Create new agent**, picks the tunnel under **MCP servers**, and fills in **Subdomain** and **Path**. Tunnels created through the Console are not available as connectors in claude.ai.